A release engineer named Tomasz runs Claude Code unattended every night with `-p`, the non-interactive mode. One job stalls on its task, and the telemetry shows a refused tool call that looks as if a configured rule stopped it. He searches his settings and finds no such rule.

The `claude_code.tool_decision` OpenTelemetry event has a specific signature for this case. After repeated blocks by the auto mode classifier, Claude Code shows a prompt to the user. In a `-p` run without `--permission-prompt-tool`, nobody is there to answer it, so Claude Code denies the call. That event reports:

- `decision`: `"reject"`
- `source`: `"config"`
- no `classifier_verdict` attribute

The `"config"` value covers several automatic sources and doesn't say which matched. Tomasz can look at the earlier events in the run for a `classifier_verdict` of `"block"`, an attribute that requires Claude Code v2.1.301 or later.